**We pay for Claude Team monthly and I'm thinking of bumping half the team up to Premium seats in the middle of the month. Would I owe a full month of the higher price?**

You would owe only a prorated amount for the days that are left. In Anthropic's monthly example, a Claude Team plan whose billing cycle began on January 1 has 10 Standard seats, and five are upgraded to Premium seats on January 15, with 16 days remaining in January:

($100 × 5 seats × 16 days) ÷ 31 days = $258.06

The payment method is charged $258.06 on January 15 for the January seat upgrades. The example uses US prices, excludes taxes, and reflects prices that are subject to change at Anthropic's discretion.